**Entering a string on the keyboard**

Keyboard entry of a whole string is one of the actions available through Claude's computer toolset in the beta Messages API. The characters to enter are passed in a string field called `text`, which the reference describes as "The text to type." That field belongs to `BetaComputerTypeInput`, the input object for the member tool whose name is `type`.

```json
{
  "text": "quarterly report"
}
```